An office manager at a small architecture studio uses Claude for daily paperwork and keeps running into the same chores with PDF files. She needs to join three drawing sets into one document, pull a few pages out of a long specification, and now and then look through a file for details that should not be passed along. She has no budget for new software.

Omitly, a plugin in the Claude marketplace at claude.com/marketplace/plugins/omitly, covers these jobs. Its listing describes it as "Free on-device PDF tools for Claude." The tools find sensitive content in a PDF, check whether a redacted PDF still exposes sensitive text, and merge, split, extract and edit pages. For her drawing sets she would use the merge tool, and for the specification she would split or extract pages. She adds the plugin with the "Add to Claude" button on its listing page.